**Q: I planned to fail my build whenever `claude ultrareview` exits nonzero, since that means it found bugs. Correct?**

No. Claude Code's `claude ultrareview` subcommand (ultrareview is a research preview) exits 0 whenever the review completed, with or without findings, so read stdout to detect bugs.

Code 1 means the review failed to launch or was stopped before finishing, the cloud session errored, the timeout elapsed, or the folder isn't trusted. That last case includes answering `n`, pressing Enter, or pressing Ctrl-C at the trust question.

Code 130 means you pressed Ctrl-C while the subcommand was launching the review, waiting for the findings, or sending the `--post` comment.